A freelance developer hosts a small booking app for a yoga studio on Render. She shipped a change on Friday, and the studio owner now says that the schedule page will not load. She wants help finding the fault, getting a fix live and keeping an eye on the app afterward, and she wonders whether anything made for Claude covers her hosting platform.

The Claude plugin marketplace on claude.com lists a plugin named Render. Its stated purpose is to "Deploy, debug, and monitor applications on Render." Those three verbs match her three jobs: debugging is tracking down the fault, deploying is putting the fix live, and monitoring is watching the app once it runs.

She can find the listing at https://claude.com/marketplace/plugins/render. That page has an install option and a "View source" link to the plugin's source.